**Does the advisor's `max_tokens` only count the visible advice?**

*I figured `max_tokens` on the Claude API advisor tool limits the advice text and that the advisor's thinking is separate. True?*

No, thinking counts too. On the advisor tool (beta), where a main executor model consults a higher-intelligence advisor model, the optional `max_tokens` field in the tool definition bounds the advisor's total output: thinking plus text together. The limit applies per advisor call.

```json
{
  "type": "advisor_20260301",
  "name": "advisor",
  "model": "claude-opus-5-6",
  "max_tokens": 4096
}
```

With this sample value, every consultation has 4096 tokens to share between the advisor's thinking and its written advice. The number of calls in a request is capped by a different field, `max_uses`.